The maker of a travel itinerary app notices that people find its connector in Claude, reach the app's login form, and have no account to enter. Her workaround is a note telling them to register on the website first and come back.

Sign-up from a connector, part of the beta for signing in with Claude, addresses this gap. New users can register for the application with their Claude account during the same flow in which they add its connector. When a person adds the connector from the Connectors Directory or from a chat suggestion, Claude displays a dialog box that offers **Continue with Claude**. The travelers who pick it become new users of the itinerary app while connecting. As a Beta Service, its endpoints, parameters, and behavior can change.